**Q: I'd like to add "rerun setup and revoke old CAs" to our quarterly maintenance checklist for the Claude Enterprise MCP tunnel. Reasonable? And who has to do the claude.ai part?**

Leave both off the checklist. Running setup and revoking a certificate authority (CA) are repairs, to be done only when a documented step or fix sends you to them.

When a fix does call for one, the tunnel's page is opened by an Owner, which here means someone with the Owner or Primary Owner role. In claude.ai the path is **Organization settings > Tunnels**:

```
https://claude.ai/admin-settings/tunnels
```

While on that page, check for a **Beta** badge, a **Beta token**, or a missing **Connect tokens** section. Those mark a research preview tunnel, for which the repair steps apply only on release 3.0.0 or later.